"Building AI agents for startups", an Anthropic article, illustrates a multi-purpose agent capability with an agent that handles personalized outreach. The same agent can send HR screening questions to candidates, draft customized marketing emails to potential customers, and follow up with investors. Anthropic adds that each of these use cases improves how the agent writes contextually appropriate messages.